The `review-pr` command in anthropics/claude-cookbooks gives Claude a fixed format for presenting a pull request review to the user. Its outline is:

```
## PR Review

**Recommendation**: APPROVE | REQUEST_CHANGES | COMMENT

### Summary

### Actionable Feedback (N items)

### Detailed Review

#### Code Quality

#### Security

#### Suggestions

#### Positive Notes
```

The Summary is a 1-2 sentence overview of what the PR does, Actionable Feedback is a checklist, and Detailed Review holds four subsections.